SEP-2148, "MCP Contributor Ladder" (created 2026-01-15), is a companion to SEP-2149, "MCP Group Governance and Charter Template". SEP-2149 defines how Working Groups (WGs) and Interest Groups (IGs) operate in the Model Context Protocol project, while SEP-2148 defines contributor roles and advancement. They intersect at two points. Leading a Working Group or Interest Group requires Member status on the ladder, and taking part in a group is a recognized pathway to advancing on the ladder.